**Troubleshooting Claude Ship after adding an approval policy**

These entries cover Claude Ship on Team and Enterprise plans. Claude Approvals, in public beta, is the check that tests GitHub pull requests against a policy file you write. Observe mode is its recommended starting point, where the check reports what the policy would decide.

**Symptom: automatic Code Review comments stopped appearing.**
Check whether `.claude/approvals.yml`, the Claude Approvals policy file, has reached the default branch. Once it is there, automatic reviews normally stop on a pull request unless a rule that matches it names the `claude/code_review` classifier. This happens with enforced policies and in observe mode alike. Add `claude/code_review` to a rule to keep the automatic reviews.

**Symptom: a pull request merged although the Claude Approvals check still listed approvers.**
The check blocks a merge only where you have made it a required check in GitHub, and it normally doesn't block in observe mode. Look at both conditions for the branch in question.

**Symptom: charges appeared while the policy was only being observed.**
Observe mode is billed. A policy file in the repository starts Claude Approvals, so look for one if you didn't expect the agent to be running.

**Symptom: the Code Review settings aren't where they used to be.**
They moved to **Organization settings > Claude Ship**, at claude.ai/admin-settings/claude-ship, along with the rest of the Claude Ship settings. You need an Owner role or the Claude Ship Admin permission to use that page.